**Zero failed items in a batch of rewritten conversations**

A job rewrites old messages in many Claude conversations, keeps their thinking blocks, and submits them through the Message Batches API. None comes back `errored`, which is the expected result when no mismatch setting was given. Blocks that no longer matched their history were discarded, or on some models may have passed through, and the items carried on. A clean batch is thus no evidence of unedited history. For the history-editing check to fail such items, each needs `"error"` as its value for `thinking.block_binding.prefix_mismatch_behavior`, a field of beta `thinking-binding-controls-2026-08-01`.